**If I flip `thinking.type` for one request, will at least my cached system prompt and tool definitions survive?**

Maybe, but don't rely on it. On the Claude API, changing `thinking.type` between requests causes a prompt cache miss on messages. The cached tools and system prompt can miss too, depending on the model. A change to `budget_tokens`, the thinking budget, has the same effect. Both settings are part of the prompt, which is why they affect caching. The exception is a value set to its default, which keeps everything cached. For planning, treat any real change to the type or budget as invalidating the whole cache.